Prompt caching on Claude Platform is eligible for zero data retention (ZDR) and is also eligible for HIPAA readiness. The ZDR eligibility has a condition: restrictions apply to Covered Models. The endpoint to which this data handling status applies is `/v1/messages`. Both ways of enabling the feature, automatic caching and explicit cache breakpoints, are ZDR eligible.